A developer at an asset manager has hacked together an experimental add-on to the Model Context Protocol (MCP) for a finance use case. It runs on his laptop, but he cannot tell whether the approach would hold up elsewhere or whether he has understood the requirements.

The MCP Financial Services Interest Group (FSIG) is a suitable venue for that exploration. The group may discuss and recommend potential solutions, and it may collaborate with relevant Working Groups to prototype approaches, including exploratory finance-specific extensions. The purpose of such prototypes is to test feasibility and clarify requirements. One limit applies: FSIG is not the default owner of standards-track deliverables. He can bring his prototype for discussion and work on it with the relevant Working Group, but he should not expect FSIG itself to own turning it into part of the standard.